The tool loop in a nonprofit's grant-writing assistant scans each Claude Messages API response for calls that lack an answer. One day it flags a block that belongs to none of the team's own tools. The assistant uses async tools, where the application answers a slow custom call with `status: "running"` and sends the outcome later.

The flagged block is a `server_tool_use` or `mcp_tool_use` block, from a server tool or the MCP connector. It has no result when no later block in the response carries its `id` as `tool_use_id`. The API runs that call when the application sends the next request, and such calls can't be async.

The loop should branch on `stop_reason`. For `pause_turn`, it returns the response with no `user` message after it. For `tool_use`, it answers the `tool_use` blocks in one `user` message. For any other value, it leaves the response out of `messages`.